`capabilities/content_moderation/data/product_listings/policies.md` is a sample policy file in the content moderation recipe of Anthropic's claude-cookbooks GitHub repository. Its title is "Third-Party Listing Policy — Northwind Marketplace", and Northwind Marketplace is a made-up marketplace invented for the example. The file serves as example data: a written policy that the recipe uses to show how plain-English policy text can be turned into rules a program can enforce.